# Timeline: from personal prototype to published MCP server

This sequence follows the guidance of build-mcp-server, a skill in the mcp-server-dev plugin of Anthropic's claude-plugins-official repository, for a Model Context Protocol (MCP) server that begins as one person's experiment.

**Stage 1: the prototype.** For a personal prototype, the skill's decision matrix recommends local stdio deployment, meaning a script launched through `npx` or `uvx` on the user's machine. The tool pattern can be whatever is fastest.

**Stage 2: preparing for other users.** The skill does not recommend local stdio for distribution, because users need the right runtime, the developer cannot push updates, and Claude Code plugins are the only distribution channel. For a server that anyone can install, it strongly prefers remote HTTP, or MCPB (a local server bundled with its runtime) if the server must be local.

**Stage 3: testing.** Phase 6, "Test in Claude and publish", begins once the server runs. The first of its four steps is a test against real Claude, done by entering the server URL as a custom connector under Settings → Connectors. Local servers use a Cloudflare tunnel for this test.

**Stage 4: review.** The second step of Phase 6 is running the pre-submission checklist.

**Stage 5: submission.** Third, the server is submitted to the Anthropic Directory.

**Stage 6: packaging.** In the fourth and last step, Claude recommends shipping a plugin that wraps the MCP server with skills.